Two tools are ready for an independent cinema's assistant, one for showtimes and one for seat counts, but the Go developer isn't sure where they belong in the request and starts hunting through the message settings. With the Anthropic Go SDK's beta tool runner, which handles Claude's tool use loop automatically, the tools are passed separately from the message parameters.

`client.Beta.Messages.NewToolRunner` takes a `[]anthropic.BetaTool` slice first and an `anthropic.BetaToolRunnerParams` second:

```go
runner := client.Beta.Messages.NewToolRunner(
    []anthropic.BetaTool{showtimesTool, seatsTool},
    anthropic.BetaToolRunnerParams{
        BetaMessageNewParams: anthropic.BetaMessageNewParams{
            Model:     "claude-opus-5-6",
            MaxTokens: 16000,
            Messages: []anthropic.BetaMessageParam{
                anthropic.NewBetaUserMessage(anthropic.NewBetaTextBlock("Any seats for the late show?")),
            },
        },
        MaxIterations: 5,
    },
)
```

In this snippet `client` is the SDK client, and both tool variables were created with `toolrunner.NewBetaToolFromJSONSchema`. An assistant with just one tool still wraps it in the slice.